`ANTHROPIC_API_KEY` must hold an Enterprise Admin API key for Python code that calls the Claude Tag API, which changes Claude's settings in Slack. The API is a beta, its header is `experimental-claude-tag-2026-10-21`, and it's available to Claude Enterprise organizations only. With the key in place, the client is created without arguments:

```python
client = anthropic.Anthropic()

page = client.beta.organization.claude_tag.slack_channels.list(
    slack_workspace_id="T01ABCD2EFG",
    slack_channel_id="C05HJKL6MNP",
)
```